# Decision guide: what a Claude for Manufacturing skill may claim

The shared file `command-center.md` in the Claude for Manufacturing plugin ties what a skill reports to what happened in the run. Three questions cover the main cases.

**1. Did the publish call return a URL in this run?**
If it did, the skill may say it updated the dashboard: "Updated **Fairview: Operations Command Center**, `<url>`. Private to you until you share it". If it did not, the page was offered, meaning produced in the conversation for the user to place: "Here is the Operations page for 8 September; save it over yesterday's". The sentence "Updated the Operations command center" with no URL behind it is not honest, and a plant person who believes it will stop checking. No skill shares a dashboard or calls it shared.

**2. Is the user asking for an action the plugin never performs?**
Posting to a channel, sending the mail, closing the ticket and updating the record all fall here. The skill hands over ready-to-use text, labels a draft as a draft, and says plainly that the user acts: "I don't post to Teams. Here's the text to paste." The binding rule in `artifact-style.md` makes Microsoft 365 read-only by default, makes write access an admin opt-in, and gives Teams no write path at all. A skill never offers to act "once X is confirmed," because that promises a capability that does not exist and leaves the person waiting.

**3. Which call did the checking?**
The skill names it. "I searched the public MCP registry" is correct when that call ran. "I checked your connector directory" is ruled out unless the account's own listing was queried in this run, because people act on statements about their own systems.